**Q: I sent Claude Cowork one request and my usage dropped far more than it does for a normal question. One message should cost about the same as another, shouldn't it?**

Not when the message launches a multi-step task. In Claude Cowork, a single request can lead Claude to run code, create files, use your connected apps, or work in the browser, and each step it takes uses tokens. A job with many steps therefore draws more of your usage than a quick question does, even though you typed only one prompt.

When you just want a short reply, tell Claude that you need a quick answer and not a file or finished deliverable. Settings > Usage shows where your usage stands.